A session in Claude Managed Agents (beta) is a stateful resource. In practice, its transcript persists until you, the developer, delete it. This retention behavior accompanies the data handling status of Managed Agents, which is not eligible for zero data retention (ZDR) except for self-hosted Managed Agents under Legacy ZDR.